**Extending a workspace-only Terraform setup beyond its first credential**

Imagine a Claude API configuration that manages only `anthropic_workspace` resources and later gains a service account and an agent. If it authenticates the Anthropic Terraform provider with an Admin API key, both additions fall outside what the key can do. Service accounts, workspace service accounts and the three federation types need an `org:admin` token, and Managed Agents resources don't take this key either. The key is also accepted for workspace members, external keys, OpenTelemetry destinations and organization user data sources, although edits to the first three belong on an `org:admin` token.